# Troubleshooting: missing rows and null fields in the Usage and Cost Analytics API

These entries apply to the beta endpoints `/v1/organizations/analytics/usage` and `/v1/organizations/analytics/cost`.

**`data` is empty and `data_refreshed_at` is `null`.** No data is available for any part of the range you asked for. If the range is very recent, try again later: data usually arrives within 4 hours of the usage and may need as long as 24.

**The latest numbers look low, or old numbers moved.** Read `data_refreshed_at`, which is in every response. Anything after that moment is absent or incomplete, and usage before it isn't guaranteed complete either. Values can be revised afterward, with no set closing date for a month.

**A filtered request succeeds but finds nothing.** Check the filter values for typos. An unrecognized API key ID, an unrecognized workspace ID, or a misspelled name in `models[]` simply matches no usage. The legacy Usage and Cost API raised an error for unknown key and workspace IDs, so code that depended on that error gets no signal now. Keep each filter list to 100 values or fewer.

**`agent_id` or `session_id` is always `null`.** On Claude Platform on AWS this is expected. The Claude Managed Agents dimensions (`agent_id`, `environment_id`, `deployment_id`, `session_id`) are never populated there, and neither are `user_profile_id`, `claude_tag_category`, and `claude_tag_user_id`.

**A child organization is absent from a parent organization's report.** The report reflects the organizations linked under the parent at request time, so one that has left disappears along with all its usage. A child with HIPAA readiness enabled is also omitted, silently. The opposite surprise happens as well: a newly linked child adds usage that predates its joining.